Checking that material suits a particular class remains the user's job, even when Claude has curriculum content to draw on. "You are the expert and know your pupils best," says the listing for the Oak National Academy connector, which asks users to check carefully that their creations fit their pupils and context. It also makes clear that Oak does not endorse Claude's outputs, which are AI-generated.